**I've barely touched my Max plan allowance this month, yet `/fast` in Claude Code says "Fast mode requires usage credits". Doesn't my plan cover it?**

Your plan's included usage doesn't pay for fast mode. On Pro, Max, Ultra, Team, and Enterprise plans, fast mode needs usage credits, the setting that allows billing beyond what the plan includes, to be turned on. While they are off, `/fast` shows exactly the message you saw.

Keep the billing order in mind once you enable them. Fast mode draws directly from usage credits. It doesn't wait for your plan allowance to run out, so you spend credits even while you have plan usage remaining.